BCG, Infosys, and SentinelOne were also building defensive cyber offerings on Claude Opus, Anthropic said on May 21, 2026, adding that it would share more on each as they became available. Anthropic stated that every partner offering described in that article runs on the same underlying Opus capability: reasoning about code, understanding which exposures translate into real-world risk, and sustaining long agentic workflows.